A platform engineer named Priya tracks how many tokens her support agent writes into the prompt cache. Her spreadsheet has a single column for cache writes, and she wants to separate the short-lived entries from the longer-lived ones.

Claude Managed Agents (beta, header `anthropic-beta: managed-agents-2026-04-01`) reports that split already. In the session object that Create Session (`POST /v1/sessions`) returns, `usage.cache_creation` holds the tokens used to create prompt cache entries, broken down by TTL (time to live). `ephemeral_5m_input_tokens` counts tokens that created 5-minute ephemeral entries, and `ephemeral_1h_input_tokens` counts tokens that created 1-hour ephemeral entries.

```json
{
  "usage": {
    "cache_creation": {
      "ephemeral_1h_input_tokens": 0,
      "ephemeral_5m_input_tokens": 0
    }
  }
}
```

Priya gives each field its own column. The `cache_creation` object and both counters are optional, so her importer tolerates their absence.